**`anthropic.sessions.events.send`: the span chain below it**

`anthropic.sessions.events.send` appears at two levels in an OpenTelemetry trace of Claude Managed Agents. The Anthropic SDK emits it as a `CLIENT` span, and the API emits a `SERVER` span of the same name as its child. A turn that the request starts hangs under the server span:

```text
anthropic.sessions.events.send   CLIENT (SDK)
  anthropic.sessions.events.send SERVER (API)
    anthropic.session.turn
```

The turn span can keep running after the server span has ended. The client span requires SDK tracing.